Labels are the last task on a coworking chain's admin panel, which lists changes to Claude's Slack setup. The developer searches the event names for "channel", "bundle" and "domain" and finds none of those words.

Claude Tag events in the Activity Feed all start with `ccr_agent_` and use their own vocabulary:

| Word in the event name | Meaning in Claude Tag |
| --- | --- |
| agent | A Slack channel or Slack workspace |
| proxy profile | A Bundle |
| proxy rule | A domain entry, or the hosts and paths that get a Bundle credential |

With that mapping, `ccr_agent_deleted` becomes "channel or workspace removed" and `ccr_agent_proxy_profile_bound` becomes "Bundle attached". A rule event needs more care, since it can concern a domain entry or a credential. The names apply to changes from claude.ai and from the Claude Tag API (beta, Claude Enterprise organizations only).